A bare request such as "create a LaTeX document" names no design goal and risks default-looking output from Claude. Course materials get a stated target when the prompt points to one, as in "match the visual sophistication of Stewart's Calculus" or "design this like a premium calculus textbook from a major publisher." Claude Academy describes this technique as activating design excellence through framing.